**Activity missing from the paused agent's session list**

An agent's session list on a self-hosted Claude Managed Agents server can look quiet while calls from that agent still begin or complete at `paused`. The list excludes sessions of coordinators, the agents that delegate to it as a subagent. Those sessions are untouched by the pause, and their sandboxes can retain access. Each such coordinator needs its own pause. The session field that identifies them is `agent.multiagent`, written `Agent.Multiagent` in C# and Go.